Diligence, the final competency of the AI Fluency Framework on Claude Academy, addresses the ethical and safety aspects of working with AI. Its aim is AI collaboration that is responsible, transparent and accountable. This sets it apart from the framework's other three competencies, Delegation, Description and Discernment, whose primary focus is the effectiveness and efficiency of work done with an AI such as Claude.